A travel coordinator has Claude look up fares in her browser, and a "prove you're not a robot" puzzle keeps appearing partway through. She asks her administrator whether Claude may attempt it. In a Claude Enterprise organization, custom roles include a capability for this, named "CAPTCHAs and other human checks."

It gives members the ability to let Claude try a CAPTCHA, or another check that the user is human, in two places: the built-in browser and Claude in Chrome, the browser extension through which Claude browses and acts on web pages for the user. Claude asks the user for permission first, so the coordinator still approves the attempt. An Owner turns the capability on in Organization settings > Roles. Custom roles affect only members whose role is set to "Custom"; Users, Admins, and Owners get permissions from those roles directly.